An organization admin sets up zero data retention (ZDR) traffic separation on the Claude API, Claude Platform on AWS, and Claude Models on Google Cloud (Anthropic managed) by creating one workspace per traffic group. The admin then turns on 30-day retention for the workspace that serves customers who aren't ZDR-eligible. If your Business Associate Agreement (BAA) covers protected health information (PHI) only when you use ZDR, don't send PHI through that workspace. Avoid the Default Workspace for either group: on the Claude API, every user whose organization role allows API access can use it.